Several minutes of silence from Claude Code during an LLM gateway test is the symptom of a bad address, a different symptom from the authentication messages. Claude Code is retrying the connection with backoff, and the error appears only afterward. The quicker diagnosis comes from the gateway's own log, checked while the command appears to hang. When no request has come in, the setting at fault is `ANTHROPIC_BASE_URL`, the variable that should hold the gateway's address.